**Question.** Production log shows `ArgumentError` on our Claude API call. The line is `client.messages.create(..., stream: true)`. I've triple-checked the messages array and the model name. Which argument is malformed?

**Answer.** Look at the method before the arguments. The Anthropic Ruby SDK raises `ArgumentError` when `client.messages.create` is given `stream: true`, because `create` is the wrong method for streaming. Streaming goes through `client.messages.stream(...)`, so change the method name and remove the flag:

```ruby
stream = client.messages.stream(
  model: :"claude-opus-5-6",
  max_tokens: 64000,
  messages: [{ role: "user", content: "Write a haiku" }]
)

stream.text.each { |text| print(text) }
```

The call now returns a stream object, so any code that expects a finished message should get it from `stream.accumulated_message`. Requests that use beta features stream through `client.beta.messages.stream(..., betas: [...])`.